An operations analyst at a marketplace is reviewing a merchant assistant before rollout. She asks where the numbers on its cards come from, and what stops a preview of a price change from describing the wrong currency or day.

In anthropics/commerce-agents, components draw their facts from session state. The shopping agent joins from `ShoppingSessionState.seen_products`, the cart, or an order read. The merchant agent, the one she is reviewing, joins from `MerchantSessionState.latest_snapshot`, `seen_series`, `seen_campaigns`, `seen_analyses`, `seen_listings`, and `seen_changes`.

For her second question, the merchant hook `enrich_change_preview` does an extra check. Besides joining data, it removes model text whose currency or weekday disagrees with the change record. If the model's note says Friday and the record says Monday, that text is removed from the preview.